`references/rubric.md` is the file that payer organizations edit to customize the decision logic of `prior-auth-review-skill` in Anthropic's anthropics/healthcare repository. It contains the complete decision policy matrix of STRICT vs LENIENT enforcement, which determines the outcome when validation checks fail. The file also holds the detailed decision logic flow and pseudocode, the override authority rules, and customization examples for lenient mode, strict compliance mode and auto-approval mode.